The earnings-analysis skill in Anthropic's financial-services repository points to three reference files:

- `references/workflow.md`: detailed Phase 1-5 instructions, with step-by-step procedures for data collection, analysis, chart generation and report creation.
- `references/report-structure.md`: page-by-page templates, table formats and formatting requirements for the DOCX report.
- `references/best-practices.md`: examples of good and bad headlines, tips, common mistakes to avoid and a quality checklist.